There is a single chance to see a new AWS Access Key ID and Secret Access Key: the moment they are created. A developer therefore has to store both securely right then, before copying them into `.env.local`. That caution, along with the instruction never to share keys publicly, appears in the README for Anthropic's Claude Customer Support Agent quickstart.